**Q: "The block is bound to a different conversation." But it's the same conversation! Did the API mix up my users?**

A: That message points at your request's contents. On Claude Fable 5.2 and Claude Mythos 5.2, it accompanies the 400 error for a failed prefix check. The check asks one thing about a thinking block: has anything ahead of it changed since the model produced it? Its scope is the `system` prompt, the `tools`, and every earlier message. So even in what you consider the same conversation, a difference in any of those triggers the error. Compare the failing request with the previous one, and look for a modified system prompt, a changed tool list, or an earlier message that was altered, moved, or removed.